# Three additions to `managedMcpServers` entries in Claude Desktop

In third-party (3P) deployments of Claude Desktop, an organization lists its MCP connectors as entries in the `managedMcpServers` setting. Version v20.24353.0, released on 2027-01-05, gave those entries three new fields. One governs what a connector is called, one lets it stand in for a built-in tool, and one lets it supply skills.

**Naming.** The release added `displayName`. An administrator who wants to rename a connector edits this field and leaves `name` untouched. Handled that way, the rename lets users keep their choices, their sign-ins and their scheduled tasks.

**Web search.** The field `replacesBuiltinTools.WebSearch` names one of the server's tools, and web search then runs through that tool. The tool has to accept the search text as `query`. Some organizations have `WebSearch` listed in `disabledBuiltinTools`, the setting that switches off built-in tools. That entry should be removed only for devices that already have v20.24353.0. An older version would, once the entry is gone, search at the organization's provider instead of through the named tool.

**Skills.** The field `skillsEnabled` applies to remote entries and is off by default. When it is on, Claude Opus 4.8 and models released after it can use the skills that the server offers. Skills can run code, and the server is able to change them at any time, so the field should be enabled only for servers that the organization trusts.

Of the three, `displayName` is the one to reach for when a connector's label is out of date, `replacesBuiltinTools.WebSearch` when searches should go through the organization's own server, and `skillsEnabled` when a trusted remote server publishes skills.